A research integrity officer at a medical school currently screens submissions by confirming that every DOI leads to a real record. All the identifiers in one suspect paper pass, and he asks himself whether that proves the references are honest.

It does not, according to the Claude marketplace listing for Scholar Sidekick, an MCP citation plugin. The listing states that the dominant fabrication pattern documented by Topaz et al. (Lancet 2026) was a real DOI paired with an invented title, and that simple identifier resolution cannot catch it. The DOI resolves because it is real, while the title printed next to it is made up.

Scholar Sidekick's `verifyCitation` tool targets this pattern. It cross-checks the cited title against the resolved record at the cited identifier, working on one citation at a time.